`/claude-code/current-issue`, `/claude-code/session-id` and `/claude-code/infra/deploy-state` are the three AWS SSM parameters that `make reset` clears in Anthropic's Long-Horizon Coding Agent Demo (anthropics/riv2025-long-horizon-coding-agent-demo, archived). Clearing them is the third of the reset's five steps, coming after the `agent-runtime` branch is deleted and `agent-building` issues are closed, and before the S3 buckets are emptied and CloudFront caches invalidated.

```bash
make reset
```